**Running none of the calls in a response**

There is a rare situation in which an application should drop a whole Claude API response and leave every tool call in it unexecuted. It arises with strict tool use (`strict: true` on a tool definition), after Claude produces a call whose input departs from the schema or whose name points to a client tool the request lacks. A booking agent, for instance, would skip its flight search and its hotel search alike. The signal to check for is the stop reason `schema_enforcement_failed`.